A platform administrator at a property-management firm set up a nightly agent that sorts maintenance requests, signing in with his own account on the firm's self-hosted Claude Managed Agents server. It saved without complaint, yet every run is refused. The agent relies on a skill that belongs to a colleague, and he assumed his administrator status covered that.

The credential used to create a scheduled deployment, an agent that runs at set times, determines what its runs can access. Created with a person's sign-in, the runs act as that person with the default access of the `user` role, even when the person is an administrator. If the runs need another person's subagent, skill, or memory store, the server saves the scheduled deployment but refuses each run.

He can remove the dependency on the colleague's skill, or create the scheduled deployment with the server API key, whose runs have an administrator's access.